`@anthropic-ai/google-cloud-sdk`, `@anthropic-ai/sdk` and `@anthropic-ai/vertex-sdk` are three Anthropic TypeScript packages, and each one targets a different endpoint. The first serves Claude Models on Google Cloud (Anthropic managed), which is the first-party Claude API served through Google Cloud. The second, `@anthropic-ai/sdk`, talks to the direct Claude API at api.anthropic.com. The third, `@anthropic-ai/vertex-sdk`, is built for the `:rawPredict` publisher-model API.